There are two ways for a Claude Code session to learn that something has changed elsewhere: it can check on a timer, or it can react when an event is pushed in. Reacting to pushed events is what channels provide, in research preview and only while the session is open. If timed polling is what you prefer, the feature to use is session-scoped scheduled tasks.